**Decision guide: should a company take part in MCP extension work?**

A company weighing involvement in Model Context Protocol (MCP) extensions, the optional additions to the core protocol, can test its concerns against the legal terms of SEP-2133. That proposal was created 2025-01-21, has Final status and records the design as accepted.

**If you worry about being locked in:** extension developers acknowledge that they are under no obligation to implement any extension. They remain free to build competing extensions and competing protocols.

**If you sell to rivals of other participants:** developers acknowledge that they may compete with one another and may license their technology to third parties, even for competing solutions.

**If you hope official status brings exclusivity:** it does not. Becoming an official extension creates no exclusive relationship.

**If an employee will maintain an extension repository:** such maintainers act in an individual capacity and apply their best technical judgment.

**If you need a particular license:** an official extension MUST be offered under the Apache 2.0 license, so a plan that cannot accept Apache 2.0 does not fit official status.

**If you want MCP branding:** placing an MCP trademark in an extension identifier confers no rights in that mark. As a third party, you may not present "MCP", "Model Context Protocol" or a confusingly similar mark so that it implies endorsement or affiliation.

**If your extension uses a term that might be someone's trademark:** do not expect a ruling from the project. MCP makes no judgment on whether terms used in extensions are valid trademarks.